Before approving a new add-on for the finance team, a startup's technical lead wants a quick sense of its scope: how many things it exposes, and what kinds.

For QuickStart, the accounting plugin in the Claude marketplace, the listing answers with a list of 24 tools, the named operations that the plugin supplies in Claude. Judged by their names, they cover seven areas:

- records, such as `create_record` and `read_record`
- reports, such as `run_report`
- preferences, such as `set_preferences`
- attachments, such as `set_record_attachment`
- notifications, through `notifications`
- a to-do list, through `todo_list`
- support requests, through `submit_contact_support_request`

She can read all 24 names under the "Tools" heading at claude.com/marketplace/plugins/quickstart. The QuickStart listing gives the names only, so these groupings rest on the names themselves.